Midway through reviewing a proposal, Gustavo, a member of an established Model Context Protocol (MCP) Working Group, learned that new governance rules had been accepted. His group had no charter yet, so he suggested freezing meetings and reviews until the document was written and approved.

No freeze was called for. SEP-2149 (MCP Group Governance and Charter Template, created 2025-01-15, status Final) set an 8-week transition period, counted from its acceptance, for existing Working Groups and Interest Groups to write a charter documenting their mission, scope, leadership and work. During that period, existing groups continued to operate under their current processes.

Gustavo's group could therefore keep meeting and reviewing as before while its Leads drafted the charter for Core Maintainer review. The allowance was tied to the transition: a group that produced no charter within the 8 weeks would be considered inactive and subject to retirement.